**Q: How much of our ZDR client code carries over to Enterprise Frontier Safeguards?**

Two pieces carry over as they are. The requests that download Anthropic's eligibility list are the same for Enterprise Frontier Safeguards (EFS) as for zero data retention (ZDR), and so is the request that marks a user profile as eligible.

For the profile itself you have a choice. If the customer has no user profile yet, create one and mark it in a follow-up request, or create and mark it together in one request. If the customer already has a profile, only the mark is needed. Note that list access for EFS arrives once you're approved and have accepted the EFS terms.